A Ruby developer who wants response headers from the Claude API takes a different path than developers in other languages. Failed calls are simple, since the SDK error for an error response exposes the ID as `request_id`. For a call that succeeded, the request ID and headers like `anthropic-workspace-id` are not read with a raw-response accessor, as they can be in the other Anthropic SDKs. The Ruby SDK uses middleware for them.